**Choosing an embedding model for tool search**

Searching Claude's tools by meaning calls for a model that converts text into embedding vectors. A light, fast one that works on the local machine without API calls is enough for the job in "Tool search with embeddings", the Claude Cookbook's Python recipe. Its vectors have 384 dimensions, whereas larger models use 768 or more. Developers who want better accuracy can experiment with those larger models. The model that the recipe picked on these grounds is SentenceTransformer's all-MiniLM-L6-v2.